**The `"schedule"` trigger type for deployment runs**

`"schedule"` is one of the two values of `BetaManagedAgentsTriggerType`, the Claude API beta type that states what triggered a Managed Agents deployment run. When a run has this trigger type, it was fired by the deployment's cron schedule. The Deployment Runs reference words it as follows: "The run was fired by the deployment's cron schedule."

```
BetaManagedAgentsTriggerType = "schedule" or "manual"
```

The alternative value, `"manual"`, covers runs started manually.